**Four resources behind one trip-planning chat**

Four Claude Managed Agents resources sit behind this app. Network access is confined to two hosts, `developer.nps.gov` and `api.windy.com`, by the environment. A vault is the second resource. The planner agent has bash enabled but `web_search` and `web_fetch` disabled, and its `multiagent` coordinator roster points to the file of the fourth resource, an Opus reviewer agent whose prompt is review-only. All four come from `ant apply`, which records their IDs in `claude-lock.json` when you provision the road trip planner quickstart in Anthropic's `claude-quickstarts` repository.